**I'm new to this and mostly use Sui. What tools does the BlockchainQuery plugin list for it?**

There are two: `sui_get_balance` and `sui_get_object`. BlockchainQuery is a plugin in the Claude marketplace that gives Claude real-time blockchain data, and Sui is one of its six supported protocols. Going by the names, the first tool concerns balances and the second concerns Sui objects. The Sui set is smaller than the others in the listing, which shows nine tools for EVM (Ethereum Virtual Machine) networks, six for Cosmos and five for Solana.